A data-journalism team's agent needs to download from one more website. The developer adds the hostname to the configuration of their self-hosted Claude Managed Agents server, saves the file, and wonders whether anything else remains to do.

The list she edited is `egress.allowed_hostnames`, the hosts that the egress gateway may connect to. The gateway is the proxy through which sandboxes reach the internet when it is on, and it answers requests for unlisted hosts with a `403` error. After adding a host, she has to apply the change.

On Docker Compose, the list is the comma-separated `CMA_EGRESS__ALLOWED_HOSTNAMES` line in `.env`, and this command applies it:

```bash
docker compose up -d
```

On Kubernetes, she follows the deployment's procedure for applying a change to the settings file. The new entry must be an exact public hostname, since the list takes no wildcards.